The lead-finder skill's Ideal Customer Profile method, in Anthropic's Small Business plugin, still works for an owner who has about twenty customers and no CRM (customer relationship management system). In that case it runs by hand. Claude is told to read the twenty customers, ask the owner which five they would clone, and find what those five share in order to describe the business's best customers.